**"1Q24," "Q1 FY24," "First Quarter 2024": does Anthropic's earnings-analysis skill account for all these labels?**

Yes. The workflow of the earnings-analysis skill, in the earnings-reviewer plugin of anthropics/financial-services, notes that companies use different terminology and tells Claude to recognize the patterns. Its examples of quarter labels are "Q1 2024," "Q1 FY24," "First Quarter 2024" and "1Q24," along with "Third Quarter Fiscal 2024," "Q3 FY2024" and "3Q FY24." It also shows how earnings release titles vary:

- "[Company] Reports Q3 2024 Results"
- "[Company] Announces Third Quarter Fiscal 2024 Financial Results"
- "[Company] Q3 Revenue Grew 15% Year-over-Year"